**Every customer token stopped working right after a colleague archived a workspace. Related?**

Check whether it was your OAuth app's default workspace. In Claude Platform Linked billing (Claude Platform OAuth, beta), requests sent with a customer's OAuth access token run in the workspace that you set as the app's default. Archiving that workspace revokes every token in it, which matches what you saw if all customers failed at once. Before anyone archives a workspace, confirm that it isn't the one set as your app's default, because the customer tokens in it would be revoked along with it.